# Code review: a model label that ignores the handover

**Context:** A Python chat app streams from `claude-opus-5-6` on the Claude API with server-side fallback, the beta feature that retries a refused request on another model in the same call. The request sets `fallbacks="default"`, `betas=["server-side-fallback-2026-07-01"]` and `stream=True`. The submitted loop over the returned `stream` was:

```python
model = "claude-opus-5-6"
for event in stream:
    if event.type == "content_block_delta":
        if event.delta.type == "text_delta":
            print(event.delta.text, end="", flush=True)
print(f"\n{model}")
```

**Comment 1: the label is hardcoded.** The stream may not begin on the requested model. After a refusal before any output, or with sticky routing, `message_start` already names the fallback model. Read the initial value from `event.message.model`.

**Comment 2: the model can change later.** A second model can take over once text has arrived, and this loop would log the wrong author. Handle `content_block_start`, check for a block of type `fallback`, and take `block.to.model`.

**Comment 3: the stop reason is never read.** `message_delta` provides `event.delta.stop_reason`. If it is `refusal`, no model answered and the app should discard the text.

The revision tracks the model and exposes the stop reason:

```python
model = None
for event in stream:
    match event.type:
        case "message_start":
            model = event.message.model
        case "content_block_start":
            block = event.content_block
            if block.type == "fallback":
                model = block.to.model
        case "content_block_delta":
            if event.delta.type == "text_delta":
                print(event.delta.text, end="", flush=True)
        case "message_delta":
            print(f"\n{model} {event.delta.stop_reason}")
```

Discarding text on `refusal` still needs to be added to the app's display code.